**Smart reports in Claude Enterprise**

A smart report is a Claude Enterprise feature that shows what a team gets done with Claude and what that work costs. Anthropic's Claude changelog announced that smart reports had become generally available for the Enterprise account type, and it listed the feature under the IT and admins department.

Three choices define a report. The person creating it picks a team, a date range, and the products to include. These selections set whose work the report examines, over what period, and in which products.

Claude then reads a sample of the team's transcripts. Working from that sample, it sorts the activity into workstreams, which are the groups that a report uses to organize a team's work. The report shows the spend for each workstream, the deliverables that were produced, and the most common points of friction. Spend answers the question of cost, and deliverables answer the question of what the team got done.

Alongside this description of past work, a smart report contains one list of recommendations. The list names two kinds of item: recurring workflows to turn into skills, and rules to add to the organization's code repository. Both kinds of suggestion appear together in that single list.